**Q: What settings do I fill in to define my agent in an agent-sdk-workshop breakout?**

A breakout (a use-case agent in Anthropic's agent-sdk-workshop repository) is configured in its Python file `config.py`, where you fill in five values:

```python
AGENT_NAME = "My Agent"

TOOL_CATEGORIES = [
    "knowledge",  # pick from COMPONENTS.md
]

SUBAGENTS = [
    "researcher",
]

SYSTEM_PROMPT = """You are a ..."""

DEFAULT_TASK = "The test prompt attendees will run first"
```

`AGENT_NAME` is the agent's name. `TOOL_CATEGORIES` is a list of categories picked from COMPONENTS.md, and your mock data files should match them. `SUBAGENTS` lists sub-agents such as `"researcher"`. `SYSTEM_PROMPT` holds the agent's system prompt, and `DEFAULT_TASK` is the test prompt that attendees run first.